**Q: What do the Deal Desk exercises actually cover, and in what order?**

Anthropic's Deal Desk workshop has seven exercises on the Claude Managed Agents sessions API, walked through in `starter/README.md`:

1. List sessions
2. Create a session
3. Send messages and outcomes
4. Retrieve a session
5. Bridge the event stream
6. Confirm gated tool calls
7. Delete a session

Four of them handle the session lifecycle. Listing uses `sessions.list`, and creation uses `sessions.create` with an agent, an environment, resource mounts and a vault; both go in `app/api/sessions/route.ts`. Retrieval uses `sessions.retrieve` and deletion uses `sessions.delete`, both in `app/api/session/[id]/route.ts`.